Claude Code and Claude Design cover different parts of building a product, according to Nate Parrott, the Anthropic product designer who built Claude Design. His advice for anyone shipping production software is to stick with Claude Code, which is for coding. Claude Design is for the other parts of design work: early ideation, collaboration, or getting buy-in on a direction before anyone commits to building it.